Going from a description to a web app at its own address is the process that one Claude marketplace plugin says it supports. The user says what the app should be, Claude writes the code, and Claude puts the app online. The plugin is Floot, and according to its listing, the code that Claude writes lives in a Floot project.